A long, base64-like string beginning with `MT` or `Nz` fits the typical form of a Discord bot token. To generate one, a user goes to the Developer Portal, opens Bot and presses Reset Token; Discord displays the value a single time. This description of the token's form and origin comes from `/discord:configure`, the skill in Claude Code's Discord plugin that saves the token.